Having sent a group of event descriptions to the Claude API, the developer of a campus events calendar prints the response object and wonders how to get from it to a Python dictionary that the rest of her code can use.

The `batch_moderate_messages(messages, unsafe_categories)` function in Anthropic's batch content moderation example ends with the steps she needs. It looks through `response.content` for the first content block whose `type` is `"text"`, parses that block's `text` as JSON, and returns the result:

```python
response = client.messages.create(
    model="claude-haiku-4-5-20251001",
    max_tokens=2048,
    messages=[{"role": "user", "content": assessment_prompt}],
)

text_block = next(block for block in response.content if block.type == "text")
assessment = json.loads(text_block.text)
return assessment
```

Here `assessment_prompt` asks for a JSON object only. The function hands back the entire parsed assessment, so the caller reads its `"violations"` array.